**A user opens two browser tabs, and our backend files both chats under one key. Does Claude Sonnet 5.5 care?**

It does if the two histories can mix. Claude Sonnet 5.5 is one of the Claude API models with preserved thinking, where each `thinking` block has a `signature` recording the conversation that produced it: the `system` prompt, the set of `tools` and every earlier message. When you replay a transcript, the API recomputes that record from what you sent and requires a match, so a block from tab A replayed inside tab B's history is sitting under the wrong conversation. Trace how your code looks up history and ask whether a block can ever cross over. Shared session keys like yours and multiplexed users are the typical routes.